**Q: Is there a fee to keep a Claude prompt cache entry alive, like a renewal charge?**

There is no renewal fee. Each time cached content is used, the entry is refreshed at no additional cost. The default lifetime, or TTL (time to live), is 5 minutes, so a prefix that requests keep reusing within that window keeps getting refreshed. The reused tokens are still billed at the model's price for cache hits and refreshes, which differs by model, but the lifetime extension adds nothing on top. When 5 minutes is too short for your traffic pattern, Claude's prompt caching offers a 1-hour cache duration, and that longer option does come at additional cost.